**Q: My Rust MCP server identifies itself as `rmcp` with a version number that isn't mine. I assumed it would pick up my project's name on its own. What did I miss?**

You left `server_info` unset. A Model Context Protocol (MCP) server built on the Rust `rmcp` crate reports that crate's own name and version unless you override them. Set `server_info` on the `ServerConfig` that `get_info` returns in your `ServerHandler` implementation, the trait that declares the server's name, version and capabilities:

```rust
fn get_info(&self) -> ServerConfig {
    let mut info = ServerConfig::default();
    info.server_info = Implementation::new("weather", "1.0.0");
    info.capabilities = ServerCapabilities::builder().enable_tools().build();
    info
}
```

`Implementation::new` takes the name and then the version. With this line from the MCP weather tutorial (revision 2026-07-28), the server reports itself as "weather", version "1.0.0".